Three estimators at a job shop share one workstation login, and the sales manager wants to know which of them actually released a given quote. The Claude for Manufacturing plugin handles this in `approval-gates.md`: "The name on a yes is the one the person gave." An approval record, meaning the note of who released a quote, who confirmed a part model at Gate 3 (the design gate) or who chose a supplier, names the person who said yes. If that person has not stated a name, the skill asks for it in the same turn. The name is never taken from the session account, an email address or git config, so the shared login does not end up on the record. When the person declines to give a name, the record says `not given`.